**I want Claude to see partial output while a long async job is still going. Is calling `add_results` more often all it takes?**

No, two parts of the Python async tool loop tutorial (Messages API, `claude-opus-5-6`) need changes, since that program sends no progress updates. The code that waits for and collects results handles only calls that finish, so extend it to handle new output as well. The `add_results` helper, which writes results into `messages`, must also tell a call's first running result from a progress update. `status` can't decide that, because both carry the same value. When the helper skips an update, keep its output and send no request. The guidance "After a response that you leave out" covers the helper change.